# Troubleshooting Shop Pay purchases made by Claude Duet

Claude Duet, a research preview for Pro and Max plans in the US, can pay for approved purchases with Shop Pay, Shopify's wallet. When something goes wrong, the right contact depends on the kind of problem.

## Claude Duet couldn't pay on a site

**Possible cause:** certain sites can block Claude Duet from paying. This is a current limitation.

**What to do:** you may need to finish the purchase yourself.

## You want a refund or a return, or the order has a problem

**Who handles it:** the store you bought from.

**What to do:** contact that store directly. The responsibility for refunds, returns and order problems sits with the store even though Claude Duet made the payment.

## You have a question about a charge or your Shop Pay account

**Who handles it:** Shop support.

**What to do:** get in touch at https://help.shop.app/en/shop/report-issue/contact-the-shop-support-team.

## Claude Duet itself had a problem

**Who handles it:** Anthropic's team.

**What to do:** describe what happened to Claude Duet in the chat. Claude Duet passes your report along to the team.

## Quick reference

| Problem | Where to take it |
|---|---|
| Refund, return, issue with an order | The store |
| Shop Pay account or a charge | Shop support |
| Claude Duet itself | The Claude Duet chat |
| Site blocks the payment | You may need to complete it yourself |